# Who finds out what in an async-tool session

A Claude Managed Agents session with async tools (beta, header `managed-agents-2026-04-01`) has several observers: the scripts that make calls, the agent, and the developer's client. They learn about events through different channels, and each channel has gaps.

**The script** discovers that the session budget has reached its cap by making a call. That first call doesn't run and returns an error. The script's next move matters: if it makes one more call after the error, the server ends it once its open calls (those still without results) have results.

**The agent** sees nothing of an MCP Task while it runs. An MCP Task is a long-lasting call that an MCP server runs as a task, and progress updates from that server don't reach the agent. An instruction such as "report the job's percentage every hour" can't be met from the task's progress reports.

**The client reading event streams** gets no special event type for MCP Tasks. They produce the events of any MCP tool call, with `agent.mcp_tool_result` arriving when the call ends. In sessions with subagents, the information is split. A subagent's call that waits on the developer shows up on the primary thread's stream at once, while a result that the server writes for it lands on the subagent's stream.

**The webhook receiver** has partial coverage. Session webhooks are supported with async tools, but a call might get no webhook.

A status page built on these channels can show that an MCP Task's call was made and that it ended. It needs both the primary and subagent streams to pair a subagent's waiting call with a result that the server wrote.